A DevOps engineer reviews an old provisioning log in which `claude mcp add` reported success on a workstation. The developer on that machine insists the tool never appeared in Claude Code, and the engineer wants to know whether the log can be trusted.

It depends on the version. Before Claude Code v2.1.283, `claude mcp add`, `claude mcp add-json`, and `claude mcp remove` reported success even when the change didn't reach `~/.claude.json`. On those versions, a success message did not prove that the MCP server was added or removed.

From v2.1.283, a failed write produces an error saying the server `was not saved to` or `was not removed from` the file. The likely causes are a lock held by other Claude Code processes, or a file that is read-only or protected by a sandbox.